**I assumed Claude Admin in Claude Models on Google Cloud (Anthropic managed) just means "admin of one workspace." Is that right?**

No, its extra reach is at the organization level. `roles/claude.admin` (Claude Admin) contains everything that `roles/claude.user` allows, such as sending messages and managing batches, files and skills. What it adds is the set of permissions checked on your Anthropic organization, the one created for your Google Cloud project during setup. Organization-level routes operate on that organization as a whole rather than on a single workspace inside it. Like the other two predefined IAM roles, Claude Admin is granted on the project, so it isn't tied to one workspace.